# Design note: the WebSocket messages for listeners in the email-agent demo

Listeners in the email-agent demo (repository anthropics/claude-agent-sdk-demos, TypeScript) are event-driven scripts that run on the backend, so the frontend needs a channel to hear from them and control them. The listeners design uses WebSocket messages for this and defines three of them, told apart by their `type` field.

**`listener_notification`** goes out when a listener is triggered. It identifies the listener by `listenerId` and `listenerName`, and it carries a `priority`, a `message` and a `timestamp`. Priority takes one of three values: "low", "normal" or "high". The `email` object is the only optional part.

```typescript
{
  type: "listener_notification",
  listenerId: string,
  listenerName: string,
  priority: "low" | "normal" | "high",
  message: string,
  email?: {
    id: string,
    from: string,
    subject: string
  },
  timestamp: string
}
```

**`listeners_update`** broadcasts the active listeners. Its payload is an array of `ListenerConfig`, the configuration object that every listener file exports, with `id`, `name`, an optional `description`, `enabled` and `event`.

```typescript
{
  type: "listeners_update",
  listeners: ListenerConfig[]
}
```

**`listener_toggle`** travels from client to server. A client sends it to enable or disable one listener, naming the listener and the state it should have.

```typescript
// Client → Server
{
  type: "listener_toggle",
  listenerId: string,
  enabled: boolean
}
```

Each message answers a different question. The first reports that something happened, the second reports which listeners are active, and the third asks for a change. Code that reads a notification should check that `email` is present before it uses `email.subject`.